**Q: Once I enable `guardrail_trace` on the Claude apps gateway, I'll see the exact words that tripped the Bedrock filter, right? And the developer can check the trace in the response?**

Neither happens. The `guardrail.trace` event that the gateway writes to its audit log leaves out the text a guardrail filter matched, and that includes the `match` field of Amazon Bedrock's trace. You learn which filter fired, under which policy and on which side (`input` or `output`), but not the matched words.

Developers don't receive Bedrock's trace data at all. The gateway removes it from each reply, whether the reply is streamed or not. The setting, `guardrail_trace: true` on a Bedrock upstream in `gateway.yaml`, requires Claude Code v2.1.314 or later on the gateway server.